**Change note: what to expect when an administrator turns the Compliance API off**

Switching off the Claude Compliance API affects integrations whose keys are perfectly valid. This note lists the effects so that they are not mistaken for credential failures.

**The general effect.** When the API is off for the organization or parent organization that a key belongs to, every endpoint answers with a 400 of type `invalid_request_error`:

```text
Compliance API is not enabled for this organization
```

This is the same response an organization sees before the API is first enabled. Recovery takes two steps: enable the Compliance API, then resend the request.

**The one exception.** A linked Claude Console organization with Enterprise Frontier Safeguards is treated differently. While its parent organization's Compliance API is off, a specific set of endpoints keeps working for that linked organization.

**Older keys in such an organization.** The age of the key matters here. A key created in the linked organization before the Compliance API turned on for that organization alone can cover every organization under the parent. The API rejects it with another 400 `invalid_request_error`, this one carrying `api_key_not_restricted_to_organization` in `error.details.error_code`:

```text
The Compliance API is on for this organization and off for its parent organization, and this key is not restricted to this organization. Create a new key restricted to this organization.
```

Resending with the old key does not address the cause. Create a new Console Admin API key in the linked organization and resend with it, since the new key is restricted to that organization.